**Q: Null vs. 0 in the managed-auth counts. Same thing?**

No. In the Claude API's Get Connector Usage endpoint (`GET /v1/organizations/analytics/connectors`, Claude Enterprise plan, `read:analytics` scope), `managed_auth_distinct_user_count` and `individual_auth_distinct_user_count` are null, never 0, in four cases:

- Managed-auth reporting is not enabled for the organization.
- The value cannot be attributed to the row.
- No credentialed requests and no managed-token mint events were observed that day. A mint event is a managed credential being provisioned for a user's use of the connector.
- The day is before 2026-07-01, the first day the data exists. The data is forward-only, with no backfill.

When credentialed requests or mint events were observed and attributed, both fields populate, and a bucket with no users reports 0.